**Where an `mcpdo tools/call --load` run executes**

`mcpdo tools/call --load` performs the MCP Inspector load run inside the daemon, using the connection's live client with its transport, headers and OAuth tokens. The whole run is a single round trip for the `mcpdo` process, so neither a long `--load-duration` nor a long staircase of stages gets cut off. Each individual call remains subject to the connection's request timeout. Paths given to `--load-scenario`, `--load-args-file` and `--load-baseline` are resolved from your working directory, because `mcpdo` reads the files and sends their parsed contents to the daemon.